A newly hired IT auditor is puzzled. The company's scanners run daily and catch a great deal, yet she keeps finding serious issues that have been open for weeks. She asks why detection does not lead to repair.

The Cogent case study on claude.com calls this the gap between finding and fixing. Scanners at large enterprises can surface thousands of findings daily, so discovery is generally effective. The hard part follows: working out which findings matter, who owns the fix and what the exact remediation steps are. Answering means pulling data from scanners, endpoint detection tools, asset inventories, threat intelligence feeds and configuration databases, then synthesizing it by hand. Because that work is slow and often inconsistent, high-severity vulnerabilities can stay open for days or weeks. Cogent's founders set out to do it continuously and at machine speed.